Very high cost and very high latency were the price, in testing, of one way to get correct answers in compliant JSON from Claude Sonnet 5.5. The tasks involved several steps, like applying a rule or totaling figures, and the method scored high on both accuracy and JSON compliance. It was the two-request split: a Claude API call devoted to the answer, plus a separate call devoted to the JSON.